An HR onboarding product runs a job that flags client companies as eligible for zero data retention (ZDR) by calling `POST /v1/user_profiles/{id}`. This week the job started returning `400`, and the developer needs to narrow down why.

A `400` on this marking update has four listed causes:

- The `platform-efs-attestation-2026-11-05` beta header is missing.
- The `elst_` ID, which identifies a version of Anthropic's eligibility list, isn't a published version or has been retired.
- The organization has no access to the eligibility list.
- The request set `efs_edc_20261119` to `{"type": "policy"}`, but the organization has to name a list version.

If the job hardcodes an old list ID, retirement is worth checking. The remedy in that case is to match the client against the newest version and mark them with that version's ID, using `{"type": "list", "eligibility_list_id": "elst_..."}`.